**Wait for idle, recreate, restart**

Pick a time when no session is running on the Kubernetes deployment of self-hosted Claude Managed Agents. Rerun, in full, the install step that generates the egress gateway's certificate authority and gateway key, ending each of the four `kubectl create` lines with `--dry-run=client -o yaml | kubectl apply -f -`. Both items are generated fresh, so the deleted `egress-ca.key` plays no part. Restart the servers with `kubectl -n cma-server rollout restart deployment -l anthropic.com/role=server` and the gateway with `kubectl -n cma rollout restart deployment/cma-egress`. That sequence renews the gateway's certificate.